A finance analyst added up his company's Claude spend for the US and global regions and wondered whether some cost carried no region at all. The Claude API's Get Cost By Dimension endpoint (`GET /v1/organizations/analytics/cost`) lets him check. Its `inference_geos[]` filter selects inference regions and accepts three values: `global`, `us` and `not_available`. The last one matches rows where the region is unset. Adding `group_by[]=inference_geo` breaks cost out per region.

```http
GET /v1/organizations/analytics/cost?starting_at=2026-09-01T00:00:00Z&inference_geos[]=us&inference_geos[]=not_available&group_by[]=inference_geo
anthropic-beta: analytics-usage-cost-2026-08-24
```

This beta endpoint requires the header shown and either an Admin API key or an API key with the `read:analytics` scope. It is unavailable to organizations with HIPAA readiness enabled, whose requests return a 400 error.